**Worked Example: Tuning the System Prompt in Agent Battle**

Suppose a participant in Anthropic's Agent Battle workshop opens `my_agent.py` and finds the `AGENT = dict(...)` block with `system` left empty. The workshop README, which names no model version, says that Claude still gets diamonds in this state because it knows Minecraft. The bot starts at y=-40 with an iron pickaxe and spare materials. What remains to improve is efficiency: diamonds per token across a 5-minute run.

**First edit.** The participant targets the three faults that the README attributes to the default agent, which are too much chat, redundant polling of state, and failure to relocate after veins. The new `system` text addresses each one, since the README says a tuned prompt fixes them.

**Quick check.** To avoid waiting 5 minutes, the participant runs:

```bash
python3 my_agent.py --eval
```

In about 30–60 seconds this scores the configuration on single-turn decision probes and names the ones it gets wrong. No Minecraft run takes place, so vein luck plays no part.

**Second edit.** The participant attaches the wiki MCP, which gives the agent a `lookup()` tool. The README warns that without a prompt nudge the agent never calls it, so the participant adds a line to `system` about using it.

**Third edit.** Because the prompt was written from scratch, the participant checks that it accounts for the start_kit inventory. According to the README, a prompt that ignores that inventory can send the agent crafting things it already has.

The participant then re-runs `python3 my_agent.py` and repeats the cycle. The README calls the last two pitfalls "real lessons about agent composition."